**Pairing notes: a tutoring chat that runs for many turns**

Two developers talked through a Python tutoring app built on the Claude Messages API with Claude Opus 5.6. The app uses adaptive thinking, in which the amount of reasoning adapts to the request and comes back in thinking blocks. They began with the turn-to-turn code.

```python
import anthropic

client = anthropic.Anthropic()
messages = [{"role": "user", "content": "Factor x^2 - 5x + 6."}]

first = client.messages.create(
    model="claude-opus-5-6",
    max_tokens=16000,
    thinking={"type": "adaptive"},
    messages=messages,
)

messages.append({"role": "assistant", "content": first.content})
messages.append({"role": "user", "content": "Now change the 6 to 4."})

second = client.messages.create(
    model="claude-opus-5-6",
    max_tokens=16000,
    thinking={"type": "adaptive"},
    messages=messages,
)
```

The reviewer approved the shape: `first.content` goes in whole as the assistant turn, the student's next message follows, and the second call repeats the same `thinking` setting.

The author proposed choosing a different thinking type for easy questions. The reviewer pointed out the caching effect, which is that a change of thinking type between requests makes the cached messages miss.

Next came session length. Thinking blocks from earlier turns stay in the conversation and are counted as input, so a long lesson carries them forward. They agreed to use thinking block clearing, which frees that space.

The last proposal was to rewrite the system prompt whenever the student changed topic and to shorten old messages by hand. The reviewer flagged both. Edits to the system prompt, the tools, or earlier messages can invalidate thinking blocks that come later in the conversation, so they decided to check each edit against the preserved thinking rules before building it.